**Briefing: the Month-End Closer managed-agent template**

**What it is.** A deployable agent for month-end close work, covering accruals, roll-forwards and variance commentary. It lives at `managed-agent-cookbooks/month-end-closer` in anthropics/financial-services, Anthropic's GitHub repository of financial services agents. That directory is the Managed Agent cookbook for `POST /v1/agents`, and it shares one source with the Cowork plugin named `month-end-closer`.

**Getting it running.** Deployment needs two exported variables and one command, run from the template's own directory:

```bash
export ANTHROPIC_API_KEY=sk-ant-...
export GL_MCP_URL=...
../../scripts/deploy-managed-agent.sh month-end-closer
```

A file called `steering-examples.json` holds example steering events.

**Security model.** Supporting invoices and vendor statements count as untrusted input. To contain them, the template isolates its work in three tiers: `ledger-reader` first, `rollforward` / Orchestrator in the middle and `poster` last. Of these, `ledger-reader` alone comes into contact with the untrusted documents.

**Link to other agents.** The Month-End Closer is on the receiving end of a handoff from the `gl-reconciler` agent. That agent sends `handoff_request` events containing verified breaks, meaning reconciliation discrepancies that have been verified, and the Month-End Closer works those breaks into the commentary it prepares for the close.